The new projects experience has two cases where a Claude Compliance API 404 is not evidence of deletion. A file ID from before the file's last save usually returns 404 even though the file remains. The API also doesn't return every project of this kind, so a 404 on one does not prove that the project or its files are gone.